Which email addresses fit a new Claude organization

Fatima set up Claude for her veterinary clinic using her work address, fatima@oakvalleyvet.example. Before telling the staff to join, she wonders which addresses they should use, since she never filled in any list of accepted addresses during signup.

The answer comes from the allowed email domain. A domain is the part of an address after the @ sign, and on Claude Team and Enterprise plans the domain used to create the organization becomes the allowed one for team members. Because Fatima signed up with an oakvalleyvet.example address, that domain is already allowed, and her staff should use their clinic addresses.

Should the clinic later need to include people with other addresses, an Owner can add further domains once the account exists, provided that the organization is not using domain capture.